**Q: We want Claude Code to work only with our claude.ai organization or Amazon Bedrock. What does the config look like, and what happens to everyone else?**

On Claude Code v2.1.285 or later, deploy a `managed-settings.json` like this one, with your organization ID in place of the placeholder:

```json
{
  "forceLoginMethod": "claudeai",
  "forceLoginOrgUUID": ["xxxxxxxx-xxxx-xxxx-xxxx-xxxxxxxxxxxx"],
  "allowedProviders": ["anthropic", "bedrock"]
}
```

A developer who is signed in to your claude.ai organization starts normally, and so does one configured for Amazon Bedrock. Sessions set up for any other provider are refused at startup. The restriction also holds mid-session: if a running session switches to an unlisted provider, Claude Code refuses it on its next request.